An operations lead named Tomás notices that one Slack channel's use of Claude is climbing fast. He has the spending report open and searches it for somewhere to lower the cap, but finds nothing to click.

He is on the Claude Tag analytics page, `claude.ai/analytics/claude-tag`. Claude Tag is Claude working in Slack, and this page opens for anyone with permission to view the organization's Analytics dashboard. It only reports spend and has no controls.

Spend limits, which cap how much of the organization's usage balance Claude Tag can draw each billing period, are changed on the usage page at `claude.ai/admin-settings/usage/claude-tag`. A limit for a single channel is set there from that channel's row in the per-channel spend table. The analytics page and the usage page link to each other, so the link on the report leads to the place where limits are set.